An organization on a Claude Enterprise plan can check how its security settings line up against the configuration Anthropic recommends, in the cases where such a recommendation exists. The comparison is made in Organization settings, through a feature called Security Center. Anthropic's Claude Code for Enterprise page marks it as beta and restricts it to Enterprise plans only.